**Q: I'm pretty new to Claude Managed Agents, and one of my sessions ran longer and cost more than I expected. Where would I even look to figure out why?**

Open the session in the Console session viewer. Anthropic's Claude changelog entry of August 19, 2026 describes it as the place to see where a Claude Managed Agents session's time and money went. The viewer has three parts for this. One is a timeline minimap. Another is a transcript of the session, grouped by model request. The third is an Inspector panel, which shows cost, raw events, per-tool statistics, and per-thread activity. For your question about spending, cost appears in the Inspector panel.